Porting a contract summarization pipeline away from Python means replacing `pypdf`, the library that reads the PDF before its text goes to Claude. Anthropic's examples name a counterpart for seven other languages. A Go service uses `github.com/ledongthuc/pdf`, and a Rust program uses `pdf-extract`. PHP code relies on `smalot/pdfparser`, Ruby on `pdf-reader`, and C# on `PdfPig`. For TypeScript the choice is `pdf-parse`, while Java projects depend on `org.apache.pdfbox:pdfbox`.